Club VJ Tomasz wants his visuals to respond to the music, with a slow repeating oscillation moving other settings between the beats. He would like Claude's help wiring up the control signals.

The skill that fits is td-chop-family, part of the TouchDesigner plugin in the Claude plugin marketplace. It builds CHOP chains, meaning sequences of TouchDesigner's CHOPs, for four purposes: audio, LFOs, animation and data-driven control. Tomasz's music response falls under audio, and his slow oscillation falls under LFOs.

Its description gives two occasions for use: "when creating CHOPs or driving parameters from CHOPs." His project involves both, since he first needs the CHOPs created and then needs them to drive the parameters of his visuals. The plugin requires TouchDesigner to be installed, with the tdmcp.tox component running in it.